An iOS app written in Swift resends an unchanged tool-calling conversation to the Claude API and still misses the prompt cache. The data is the same, but the language may have arranged the JSON keys differently during conversion, and cache hits depend on identical prompt segments. A Go backend is exposed to the same problem. The place to look is the `tool_use` content blocks, whose keys should be serialized in a stable order.